Where does a company see its charges when it uses Claude through Azure? They show up on the Azure invoice, next to the other services billed there. According to Anthropic, putting Claude usage on that same invoice makes expenses simpler to manage. This applies to Claude in Microsoft Foundry, and Anthropic lists the feature under the name "Consolidated billing."